A person who connects Claude to Databricks by signing in with their own Databricks account does not give Claude any reach beyond what that account already has. The data Claude can read and the functions it can run are limited to those the account is allowed to use. These permissions are the ones held in Unity Catalog, and this behavior of the Databricks connector is called governed access.